A workbook with several tabs may contain an error whose cause needs finding, an empty template that needs filling, or a gap where a new model should be. All three jobs are covered by one tool, which tracks errors to their root causes and fixes them, populates existing templates, generates models, and operates across tabs. That tool is Claude for Excel, Anthropic's add-in for Microsoft Excel on Pro, Max, Team, and Enterprise plans.